**When two parallel boxes have different font sizes, I've always shrunk both to the smaller size to be safe. Is that what the Pitch Agent does too?**

Not by default. The font verification process in the pitch-deck skill of Anthropic's Pitch Agent plugin (anthropics/financial-services repository) prefers the larger size whenever the content fits at that size. The smaller size is the fallback for content that does not fit, and then it is applied consistently. The full process starts by identifying all text boxes at the same hierarchy level and checking the font size of each one. If any box differs, all of them are adjusted to match, using that larger-if-it-fits rule to pick the size.